The web fetch tool on Claude Platform returns fetched web content in the API response. In the Messages API, the content appears in a `web_fetch_tool_result` block, which holds a `web_fetch_result` with the URL and a `document`. This is part of the tool's data handling for `/v1/messages`. An example block for a plain-text result:

```json
{
  "type": "web_fetch_tool_result",
  "tool_use_id": "srvtoolu_xyz789",
  "content": {
    "type": "web_fetch_result",
    "url": "https://example.com/article",
    "content": {
      "type": "document",
      "source": {"type": "text", "media_type": "text/plain", "data": "Article content..."}
    }
  }
}
```